**What am I actually trading off when I pick a way to build with Claude?**

*My team lead asked me to justify our choice in one sentence, and I can't name the deciding factor.*

The deciding factor is how much control you keep versus how much implementation work you hand to Anthropic. Claude has three build paths, each at a different point on that scale. On the Messages API, you keep the most control and write the agent loop (the cycle that drives an agent's work) yourself, running your own tools and infrastructure. The Claude Agent SDK provides the loop and tool execution in a process you operate. Claude Managed Agents offloads the most, because Anthropic hosts the loop, tool execution and runtime. Your one sentence should say how much of that work your team wants to own.